Anthropic's C# SDK treats AWS and Bedrock as two providers, each delivered in a separate package with a separate changelog. A developer searching the anthropics/anthropic-sdk-csharp repository therefore has to distinguish between them. The Bedrock provider is called Anthropic.Bedrock. The AWS provider, whose version history is recorded apart from Bedrock's, is the package named Anthropic.Aws.